Invariant I5 requires a SHA pin on external Claude plugin marketplace entries, but specific plugins can be allowed to leave `source.sha` out. A malformed SHA remains a failure regardless. Whoever grants such an exemption should give the identical list of plugin names to the `bump-plugin-shas` action as well. In the `validate-plugins` action of anthropics/claude-plugins-community, the names go in the `sha-exempt` input.